After an hour of building a lab rubric with AI, a chemistry teacher cannot remember which lines were his, which prompt finally worked, or why he deleted a whole category. He would like notes that are more useful than a saved chat.

Part II of the "End-to-end 4D workflow" exercise, in the Claude Academy course AI Fluency for K-12 Educators, gives him questions to answer as he works through the task with AI. The 4D workflow joins Delegation, Description, Discernment, and Diligence. He records what he asked AI to do, how he framed it, and whether he revised the prompt. He notes what the output got right and what was wrong, thin, or missing. He writes down what he kept, changed, or threw out, with reasons. He also logs what he added that only he could provide.